UKG Bryte, the Claude marketplace plugin for UKG HR and workforce data, lists three tools:

```
run_read_tool
run_write_tool
search_tool
```

The plugin as a whole reads UKG people and time-off data, such as the employee directory and time-off balances, and can submit time-off requests after the user confirms the details.